**Tracing how Claude got into a Slack channel nobody invited it to**

When Claude turns up in a Slack channel and the audit log has no inviter, Claude Tag did not wander in at random, so the search for a cause is short. A member may have accepted a channel suggestion in a direct message with Claude, which is the **Add to channel** button. Someone may have approved a draft meant for a public channel Claude hadn't joined, which is **Approve and post**. Or the public channel's name fits a rule an admin configured, called an auto-join channel pattern. No other unprompted route exists.